A network administrator at a media company has a friendly short address that bounces visitors to a longer internal one. Owen would like to hand developers the short address for the server that relays their Claude Code requests.

That server is an LLM gateway, and serving one behind a redirect is something to avoid with Claude Code, for two reasons. On inference requests, the ones that ask a model for a response, a redirect can drop the request body or strip the credential header. Model discovery, which fills Claude Code's model picker from the gateway's `GET /v1/models` endpoint, treats any redirect as a failure so that the credential cannot leak to a redirect target.

Owen can either distribute the longer address or make the gateway serve HTTPS directly at the short one. The address developers receive must be the exact one the gateway serves.